**Is it overkill if my Claude Managed Agents agent launches a multi-agent run for a two-document job?**

Usually, since every agent in a workflow run uses tokens. With dynamic workflows (beta, `multiagent_20261001` type, unavailable on Amazon Bedrock), let the system prompt separate the tasks that call for a run from the small ones the agent should finish alone. A contract reviewer can draw the line like this:

```text
You review contracts. When you're asked to review more than a few contracts, start a workflow run that reads them in parallel and combines the findings. Review one or two contracts yourself, without a run.
```

From there, create a session as you would for any agent and describe the work in a `user.message`. That message can also ask for a run directly.